As the work handed to Claude keeps growing deeper and more diverse, in both amount and type, two things will evolve: the way organizations use Claude Code on Google Cloud and the value they draw from that usage. This expectation appears in the October 27, 2026 claude.com article "Manage costs and demonstrate ROI for Claude Code on Google Cloud." For measuring every aspect and outcome of a deployment, the article offers as a stable starting point its three levers of guiding usage, overseeing spend and identifying value, called the control → track → prove framework.